# How to Archive an MCP Tunnel with curl

These steps archive an MCP tunnel through the Archive Tunnel endpoint of the Claude API. The endpoint belongs to the Tunnels API, which is in research preview. Archival cannot be undone, so confirm the target before you run anything.

**1. Find the tunnel ID.** The endpoint has a single path parameter, `tunnel_id`. It is a string, and tunnel IDs look like `tnl_...`. Store yours in the shell variable `TUNNEL_ID`.

**2. Include the beta header.** Every Tunnels API request needs `anthropic-beta: mcp-tunnels-2026-06-22`.

**3. Send an empty POST.** The request carries no body, so the command sets `Content-Length: 0`.

```bash
curl https://api.anthropic.com/v1/tunnels/$TUNNEL_ID/archive \
    -X POST \
    -H 'Content-Length: 0' \
    -H 'anthropic-version: 2026-10-21' \
    -H 'anthropic-beta: mcp-tunnels-2026-06-22' \
    -H "Authorization: Bearer $ANTHROPIC_API_KEY"
```

The command authenticates with the API key held in `ANTHROPIC_API_KEY`, passed as a bearer token in the `Authorization` header.

**4. Read the response.** A successful call returns a `BetaTunnel` object, which represents the MCP tunnel. An example 200 response with placeholder values looks like this:

```json
{
  "id": "id",
  "archived_at": "2019-12-27T18:11:19.117Z",
  "created_at": "2019-12-27T18:11:19.117Z",
  "display_name": "display_name",
  "domain": "domain",
  "type": "tunnel"
}
```

Both `archived_at` and `created_at` hold timestamps, and `type` has the value `"tunnel"`. The other three fields are `id`, `display_name` and `domain`.